In a birdwatching log written in Ruby, a tool gives Claude lengthy species accounts. The first draft of the caching code grabs the newest message in the conversation and tags every piece of it, without asking what that message is.

The Ruby SDK's tool runner (beta) appends a turn's tool results as the last, user-role entry of `runner.params[:messages]`, so the code should confirm it is looking at such an entry. Three checks come first: the entry exists, its `:role` is `:user`, and its `:content` is an array. Within the array, only blocks whose `:type` is `:tool_result` are changed.

```ruby
tool_results_message = runner.params[:messages].last

if tool_results_message && tool_results_message[:role] == :user && tool_results_message[:content].is_a?(Array)
  tool_results_message[:content].each do |block|
    if block[:type] == :tool_result
      block[:cache_control] = {type: "ephemeral"}
    end
  end
end
```

The role and type are compared as symbols. Run this after `runner.next_message` returns and before the next request; `cache_control` turns on prompt caching for those results.